**Fetching a skill with a gcloud access token**

An access token from the gcloud command line can authorize a skill lookup when it is sent as a bearer token in the `Authorization` header. In this request the project and the workspace ID are part of the URL path, and no workspace header is sent.

```bash
curl https://claude.googleapis.com/v1/projects/$ANTHROPIC_GOOGLE_CLOUD_PROJECT/locations/global/workspaces/$ANTHROPIC_GOOGLE_CLOUD_WORKSPACE_ID/invoke/v1/skills/$SKILL_ID \
    -H 'anthropic-version: 2026-10-21' \
    -H "Authorization: Bearer $(gcloud auth application-default print-access-token)"
```

The command shows how Get Skill, a beta endpoint of the Claude API, is called on Google Cloud (Anthropic managed).